Business information that is non-public or competitively sensitive does not belong in discussions of Model Context Protocol authorization held in `#auth-ig` or on the group's call. A participant sharing deployment results or vendor constraints therefore leaves such details out. The Authorization Interest Group lists this material as out of scope, per the MCP Antitrust Policy.